# Reading a release log: four attempts to change a served version

A release job used the Claude Enterprise Plugins API to roll back an organization-owned plugin in the library marketplace, with content scanning on. It called `POST /v1/organizations/plugins/{plugin_id}` four times.

**Attempt 1: `409`, no `error_code`.** An upload to the plugin or another served-version change was still in progress. The job waited briefly and retried. Had the code been `scan_pending`, the conflict would have meant that members could not be served that version; `400 scan_failed` rejects such versions too.

**Attempt 2: `409 skill_name_taken`.** The target version contained a skill whose name an organization skill now used. The options were to select another version, upload one with the skill renamed, or remove the organization skill in claude.ai. The team selected another version.

**Attempt 3: `503`.** This status is usually temporary, as when a scan result is unavailable. The request is safe to repeat, so the job backed off under its own retry limit. Any `5xx` might hide an applied change, so the job is written to check with the Python SDK (scope `read:plugins`) before it gives up:

```python
client = anthropic.Anthropic()

plugin = client.organization.plugins.retrieve("plugin_01Hq3vX8kZcN2mB7pR4tY9wL")
print(plugin.served_version_id)
```

A persistent `503` would have called for another version or a message to support.

**Attempt 4: success.** Two effects followed. A newer build that had been waiting for its content scan remained stored, but the wait was canceled, so it will be served only if someone chooses it. Saves in claude.ai also stopped changing the served version, and they will not change it until someone chooses a version in claude.ai or a publish into the plugin goes through. The plugin stays pinned after either event.